`items.resource`, in the `anthropic_rbac_role_permissions` data source of the public-beta Anthropic Terraform provider, says what a role's permission applies to. It is a tagged union, meaning that the kind of resource determines which identifier fields are present. Five kinds exist, each appearing as a nested read-only attribute:

```text
all_connectors
connector
connector_scope
connector_tool
organization
```